Grace keeps a text file of prompts on her desktop. Each quarter, when one of her companies reports, she opens it and retypes the same requests: fetch the release and transcript, compare them with her spreadsheet, list the shaky assumptions, write a brief.

Since a post-earnings model update is the same loop every quarter, Claude Cowork lets her keep the version that works. Once a Cowork conversation gives her the result she wants, Grace saves it as a skill, a reusable version of that workflow, and the next earnings report starts one click in.

The conversation worth saving is the one in which Claude pulled the release and call transcript through the S&P Global connector, read the model from her attached folder, flagged forecast misses and unsupported assumptions, and wrote a brief with cell references for Claude for Excel. She gets it working first and saves it afterwards.